The `thread` field is what turns an ordinary Claude Messages API request into part of a message thread, a beta feature that keeps a conversation on the server for a short time. The SDK thread helper can fill it in, but you can also add it to each request by hand through cURL, the CLI, or a regular SDK call. When you work this way, attach the `message-threads-2026-08-12` beta header to every request in the thread.

```python
thread={"type": "create"},
betas=["message-threads-2026-08-12"],
```

Those two Python arguments go into `client.beta.messages.create`.